**A teammate says denying uploads and batches on our Claude Platform on AWS workspace implicitly permits everything else, so `POST /v1/messages` will just work. True?**

Your teammate is mistaken. The lockdown policy for Zero Data Retention (ZDR) workspaces, which denies `CreateBatchInference` and `CreateFile`, consists of a Deny and nothing more, and a Deny-only IAM policy hands out no permissions at all. It leaves synchronous inference available only in the sense that it doesn't block it. Permission for `POST /v1/messages` comes from the `CreateInference` action, which some Allow policy must grant. Attach the lockdown together with one: either the AWS managed policy `AnthropicInferenceAccess`, or a custom policy that allows synchronous inference on that single workspace ARN.